Three departments of a university share one PHP library for drafting feedback on student essays with Claude, and each department's cloud account sits with a different provider. The maintainer has begun sketching a hand-written HTTP wrapper per cloud.

Those wrappers can be dropped, since the Anthropic PHP SDK already has a client class for each platform:

| Platform | Class |
|---|---|
| Google Cloud (Google managed) | `Anthropic\Vertex\Client` |
| Google Cloud (Anthropic managed), beta | `Anthropic\GoogleCloud\Client` |
| Amazon Bedrock (`bedrock-mantle`) | `Anthropic\Bedrock\MantleClient` |
| Amazon Bedrock (`bedrock-runtime`) | `Anthropic\Bedrock\Client` |
| Claude Platform on AWS, beta | `Anthropic\Aws\Client` |
| Microsoft Foundry | `Anthropic\Foundry\Client` |

The cloud vendor's name alone doesn't settle the choice: Google Cloud has two offerings and AWS has three. The maintainer asks each department which offering it uses and picks that class. `Anthropic\Aws\Client` requires `aws/aws-sdk-php`, and `Anthropic\GoogleCloud\Client` requires `google/auth`, each as a soft dependency.